Custom fields are likely to show up when the Claude for Manufacturing plugin works with one of its supported ERPs, because each account tends to be heavily customized. That ERP is Oracle NetSuite, whose vendor-native MCP server can both read and write. A different limit applies to another supported system, whose first-party integration is restricted to the desktop app: Autodesk Fusion. The plugin's known-systems registry, kept by the `custom-connector` skill, places each of the two at Tier 1.